A dense slide may have just one section that needs trimming. Selecting that section and giving an instruction such as "Simplify this section," with a request to condense it into one line, rewrites the selected content and nothing else on the slide. A section listing DORA, GDPR, a RegTech market figure, and regulatory sandboxes shrank to a single line this way while three neighboring sections stayed the same. The edit stays contained because Claude for PowerPoint is aware of the selected slide and object.